A library cataloguing vendor has permission from its Anthropic and AWS account teams to offer university libraries customer-controlled storage for retained Claude prompts and responses on Amazon Bedrock. The developer on the task wants to know what to type first.

The application to become an Enterprise Frontier Safeguards (EFS) platform opens with two AWS CLI commands (version 2.42.0 or later), run in this order. The first turns on outbound identity federation, through which AWS confirms to Anthropic that the account belongs to the vendor:

```bash
aws iam enable-outbound-web-identity-federation
```

The second starts the application for the platform program:

```bash
aws bedrock start-trusted-access-program-account-application \
  --program-identifier anthropic-efs-platform \
  --region us-east-1
```

Its response includes an `applicationToken`. That token goes into the Verification Portal link, which has to be opened within an hour and handled as a secret.